"Capture the partial response" is step one in recovering an interrupted Claude Messages API stream on Claude 4.5 models and earlier. The partial response is every piece of content that was successfully received before the error occurred, and the client saves all of it. Step two builds a continuation request from that saved content, and step three resumes streaming. A message can contain `text`, `tool_use` and `thinking` blocks, and the last two cannot be partially recovered. With structured outputs or strict tools, the partial output should be discarded and the request repeated.